Priya leads a small payments team and has been told to get her engineers using an AI coding tool. She has no training budget and cannot pull people away for a full day. What she wants is something short that ends with real work done.

Anthropic offers a free virtual workshop that fits: "Claude Code, Level 1: From Ticket to Pull Request." It runs 90 minutes, and it is held on multiple dates, so the team can pick a session that suits their schedule. Over those 90 minutes, each attendee uses Claude Code to take a ticket all the way to a reviewed pull request. Priya can send her engineers to whichever date works, at no cost and without travel, since the session is online.